A grant-proposal editor tunes `thinking` for its primary model but wants the backup model to use whatever that model does by default.

Server-side fallback on the Claude API, which retries safety-classifier refusals, offers this under the `server-side-fallback-2026-07-01` beta. Setting a field to `null` on a `fallbacks` entry bypasses the request's value, and the attempt gets the fallback model's default:

```json
{ "fallbacks": [{ "model": "<permitted model>", "thinking": null }] }
```

`max_tokens` is the exception, because `null` there counts as not set.

The same rule can apply by accident. If a client library serializes unset fields as `null`, it clears effort, task budget, `thinking`, and `speed` on every entry. The SDK omits unset fields, so the problem doesn't arise there. With another library, the developer inspects the outgoing JSON.